**Runbook for the admin who monitors a submitted EFS application**

Use this runbook after your company has applied for Enterprise Frontier Safeguards (EFS, in beta) in Anthropic's Verification Portal from Claude Platform, Claude Platform on AWS or Claude Models on Google Cloud (Anthropic managed).

**During the wait**

1. Watch your inbox, since Anthropic emails the decision. On Claude Platform on AWS and Claude Models on Google Cloud (Anthropic managed), that email might not reach you, so look at the portal too.
2. If the company plans to accept the EFS terms, start work on the program requirements now. Meeting them can take time.
3. Tell developers that Covered Models, the models that require data retention, run only with retention unless the organization already holds a data retention exemption. An organization with Legacy zero data retention (Legacy ZDR) can turn on 30-day retention for a workspace, and Anthropic then retains that workspace's prompts and responses.
4. Record every workspace where you do this. The setting stays on after approval until someone changes it at https://platform.claude.com/data-controls/retention.

**When the page changes**

- For **Approved** with **Finish setup**, continue to setup.
- For **You're approved** with **Set up organizations**, click **Contact support** about EFS, because its terms aren't open to your company.
- For **Setup isn't open for this organization yet**, click **Contact support**. Approval came through, but this organization can't accept the terms.
- For **Not eligible yet**, the application wasn't approved or the approval ended. Check whether the page says when you can apply again. If it does, hold off until then and click **Apply again**. If it doesn't, click **Contact support**.